**Q: Is there an env var for Claude Code's effort level? And can I make it send no level at all?**

Both needs are covered by `CLAUDE_CODE_EFFORT_LEVEL`. Give it a level name to set the effort level, which controls how much Claude reasons:

```bash
export CLAUDE_CODE_EFFORT_LEVEL=high
```

To have Claude Code send no effort level, set the variable to `auto` or `unset` instead:

```bash
export CLAUDE_CODE_EFFORT_LEVEL=unset
```

Here `unset` is a literal value that you assign to the variable. A level set this way comes first when Claude Code resolves effort, ahead of `/effort`, `--effort`, and settings. The variable accepts `max`, which is how you keep that level across sessions, but it doesn't accept `ultracode`.